After a pause, a scheduled deployment in Claude Managed Agents (beta) comes back with no catch-up runs. If a daily cron schedule missed three triggers while paused, those three are never made up, and the agent's schedule picks up at the next time the expression matches. The operation that resumes things this way, and that also clears the deployment's `paused_reason`, is unpause. In Python:

```python
client.beta.deployments.unpause(deployment.id)
```